# Design note: organizing support escalation on a Claude Enterprise plan

**Goal.** Decide who in a Claude Enterprise organization contacts Anthropic's human Product Support team, and how.

**Background.** Members without an Owner role chat with Fin, Anthropic's AI support agent. By default, Admins and Owners keep access to human support. Primary Owners and Owners can also designate support contacts, who are members allowed to reach human support without holding an Owner role. A designated contact who is chatting with Fin gets the option to wait for a human. Any other member's conversation is handled by Fin, and when escalation is needed, the Primary Owner, an Owner or a designated support contact reaches out for that member.

**Decision 1: designate contacts instead of promoting people.** Internal help desk staff can be made support contacts, which gives them a path to specialists without an Owner role.

**Decision 2: standardize the first message.** Support contacts report problems that belong to other people. Their opening message should state the affected person's work email address, attach any error messages or screenshots, and say when the issue started. Doing so avoids an extra exchange of questions.

**Decision 3: plan for outages.** On qualifying Enterprise plans, organization owners and admins have prioritized options in the support messenger for a business-critical outage. The runbook should name those people and point to Anthropic's status page, where platform status is always available.

**Decision 4: no phone step.** Anthropic supports customers in writing, through the messenger and email, and offers no phone, video or live chat support. When a live working session is needed, an Enterprise customer arranges it through the Anthropic account team.